**`claude mcp get` and plugin servers**

`claude mcp get` conceals the values configured for a Claude Code plugin's stdio or WebSocket Model Context Protocol (MCP) server, since those values can carry credentials. A stdio server is printed with `Command: stdio` and each environment variable as `NAME=[REDACTED]`. A WebSocket server is printed with `URL: ws` and each header as `<name>: [REDACTED]`, and `claude mcp list` puts `ws` where the URL would be. The real configuration is in the plugin's `.mcp.json` or `plugin.json`, readable after locating the plugin on disk.